`usage.speed` is the only setting resolved for an attempt that a server-side fallback response reports on the Claude API. It's useful because speed can change on a fallback. A `speed: "fast"` inherited from the request drops to standard speed on a fallback model that doesn't support it, under both `server-side-fallback-2026-07-01` and `server-side-fallback-2026-06-01`. Placement changes the result: `speed: "fast"` written on a `fallbacks` entry for a model with no fast mode returns a 400 error.